In a factory's back office sits an old server that engineers still log in to with keys made years ago. After the January update, Ingrid, the systems administrator, heard that remote coding sessions could no longer connect to it.

Claude Desktop v20.24353.0 (2027-01-05) removed `diffie-hellman-*` key exchanges and DSA keys from its built-in SSH client. On third-party deployments without the Enterprise Admin Console, it also removed those key exchanges from OpenSSH. A server that offers only `diffie-hellman-*` exchanges, or an engineer who still uses a DSA key, is affected.

Ingrid has two jobs. She replaces any DSA keys. For the key exchange, the method that client and server use to agree on a session key, she either updates the old server or adds `ecdh-sha2-nistp521` to `KexAlgorithms` in its `sshd_config`.